Suspected high ambient RNA contamination is one reason to tighten cell filtering in a single-cell RNA-seq analysis. Seeing many low-quality cells in the quality control plots is a second, and finding quality-driven clustering in downstream analysis is a third. In each case the suggested change is a lower MAD threshold, where MAD stands for Median Absolute Deviation and fewer MADs around the median means stricter filtering. The advice belongs to the scverse guidelines of the single-cell-rna-qc skill, found in the bio-research plugin of Anthropic's knowledge-work-plugins repository.